**Running Claude Code in CI without my personal setup loading?**

*Scripted calls. Don't want hooks, MCP servers, or memory pulled in. Is there a flag?*

Use bare mode, which you turn on with `--bare`:

```
claude --bare
```

Started this way, Claude Code leaves out your hooks, skills, custom commands, subagents, MCP servers, auto memory, and `CLAUDE.md`. Bare mode is the recommended choice for CI and scripted calls.

One exception matters: skills located in a directory that you pass with `--add-dir` are still loaded. A pipeline that needs a particular skill can therefore combine `--bare` with `--add-dir` pointing at the directory holding it. Remember too that `CLAUDE.md` is skipped, so the instructions written there don't load in a bare session.